**Memory can be copied on an already-migrated computer**

A computer that finished moving Claude Desktop from a cloud provider to Claude Enterprise earlier can still have its old memory copied later on. This occurs when Anthropic switches on memory migration for the organization after that computer's migration. Users aren't asked first, and whether the late copy runs on a given computer depends on one configuration key still being deployed on it: `importThirdPartyHistoryIntoOrgUUID`.